Graham is helping his retired father link an MSN mailbox to Claude so it can help plan a trip. A Microsoft consent screen comes next, and Graham wants to know beforehand what a normal request contains.

The feature is Claude's Microsoft 365 connector, which accepts personal Microsoft accounts on Free, Pro, Max, and Ultra plans. A personal account requests these permissions for Microsoft Graph, the API the connector calls:

- Basics: `User.Read`, `offline_access`
- Mail: `Mail.Read`, `Mail.ReadWrite`, `Mail.Send`
- Mailbox settings: `MailboxSettings.Read`, `MailboxSettings.ReadWrite`
- Calendars: `Calendars.Read`, `Calendars.ReadWrite`
- Files: `Files.Read.All`, `Files.ReadWrite.All`
- People: `People.Read`

Sign-in additionally asks for `openid` and `email`. Graham's father consents for his own account, with no administrator step.